**A coworker shared a skill with me in Claude. I hit Remove, but it's still sitting in my list. Bug?**

That's the intended behavior. For a skill (a directory of instructions, scripts, and resources that Claude loads for a specific task) that someone shared directly with you, removing it in claude.ai or the Claude desktop app just switches it off. The entry stays in your skills list so that you can turn it back on whenever you need it.

The outcome differs for skills from other sources: one you created or uploaded is deleted, and one you added from the directory comes off your list.